What an organization's policy promises and what its practice actually does can drift apart, and one Claude plugin watches for that gap. The same plugin drafts data subject access request (DSAR) responses on the right statutory timeline, checks data processing agreements (DPAs) against the user's own playbook, and triages both privacy impact assessments (PIAs) and data protection impact assessments (DPIAs). Anthropic lists it for legal professionals under the name Privacy Legal.